**Q: My team's Google Cloud bill keeps creeping up. Is there a Claude plugin aimed at bringing GCP spending down?**

Yes. Followrabbit is a plugin listed in the Claude plugin marketplace, and its purpose is cloud cost optimization for infrastructure on GCP (Google Cloud Platform). The listing sums up its job as "Cloud cost optimization for GCP infrastructure." In practice, the plugin covers two tasks: it reviews changes for their cost impact, and it auto-applies savings recommendations. Both tasks run through a command-line tool called the followrabbit CLI. GCP is the cloud platform that the Followrabbit listing names, so the plugin matches a team whose infrastructure runs on Google Cloud.